**Retrieve a Credential URL on Google Cloud (Anthropic managed, beta)**

On Google Cloud (Anthropic managed), Retrieve a Credential fetches one credential from a vault through the host `claude.googleapis.com`. The Google Cloud project and the workspace ID are both part of the URL path, the location segment is `global`, and the vault path follows `/invoke`:

```
https://claude.googleapis.com/v1/projects/$ANTHROPIC_GOOGLE_CLOUD_PROJECT/locations/global/workspaces/$ANTHROPIC_GOOGLE_CLOUD_WORKSPACE_ID/invoke/v1/vaults/$VAULT_ID/credentials/$CREDENTIAL_ID
```